**`WebSearchToolResultBlock` and `WebSearchResultBlock`**

`WebSearchToolResultBlock` and `WebSearchResultBlock` have similar names but different roles in a response from Claude's built-in web search tool (`web_search_20250305`). The `WebSearchToolResultBlock` contains the search results. A `WebSearchResultBlock` is one individual search result, with a title and a URL. The name with "Tool" in it refers to the results as a whole, and the name without it refers to a single entry. Both appear in the Claude Academy course "Claude with Google Cloud's Vertex AI".